`anthropic.NewUserMessage` is variadic in the Anthropic Go SDK, so it accepts any number of content blocks. A manual tool loop uses this to return tool output to Claude: all the `tool_result` blocks produced for one response are gathered in a `[]anthropic.ContentBlockParamUnion`, then spread into a single user message that joins the history.

```go
messages = append(messages, anthropic.NewUserMessage(toolResults...))
```